After finishing a Zoom conference room project, consultant Kwame has moved on to a call centre client that keeps customer contact lists in Zoom. He expects each permission to come in the same two versions he saw before and goes looking for the second one.

The Zoom plugin in Anthropic's knowledge-work-plugins repository shows a difference in its granular scopes reference. Conference Room Connector (CRC) scopes are listed at two levels, `:admin` and `:master`, where the level is the final part of a granular OAuth scope. Zoom Contact Center address book scopes start with the prefix `contact_center` and are listed only at `:admin`.

```
crc:read:room:admin
crc:read:room:master
contact_center:read:address_book:admin
```

Kwame will find no `:master` entry for any address book endpoint in that reference, so his scope list for the address book work uses the `:admin` forms.